A scenario guideline, which pairs a situation with the reply expected of a Claude persona, may quote either the opening words of that reply or a whole sentence. Anthropic's AcmeBot enterprise chatbot example uses both forms. "Per ISO/IEC 25010, we prioritize..." (best-practice questions) and "To ensure accuracy, please clarify section 3.2..." (an unclear document) trail off after the first words. "I cannot disclose TechCo's proprietary information." (questions about AcmeTechCo IP) is complete.